**Q: We never thought about cache lifetime on earlier models. Now our Claude Opus 5.6 agent kicks off an eight-minute build, and the prompt cache has expired by the next request. What should change?**

Switch to the 1-hour cache duration. The prompt cache lasts 5 minutes by default, so an eight-minute build outlives it. You may be meeting this now because Claude Opus 5.6 can be more likely to run long commands or tests, which gives the cache time to expire while the command is still going.

The condition to check is whether your commands take longer than those default 5 minutes. Writes to the 1-hour cache cost more, so choose the duration per workload rather than moving every request over at once.